**A "bound to a different conversation" error before the message is sent**

A harness can receive the 400 text "The block is bound to a different conversation" before it has called `/v1/messages` for that turn. The error comes from preserved thinking on Claude models such as Claude Fable 5.2: a replayed thinking block no longer matches the history that produced it, and the request is in `error` mode. If the harness measures each request's size before sending, that measuring call carries the same edited history and faces the same check. The rejection therefore arrives first from the Claude API's `/v1/messages/count_tokens` endpoint.